**`compaction` entries in `usage.iterations`**

A `compaction` entry in the `usage.iterations` list of Claude's beta Messages API reports what the compaction operation itself used. Compaction is the server-side request that summarizes the context being closed. The entry does not measure the context that was compacted away, and its counts can be much smaller: a compaction that closes a context of about 200k tokens can report only a few thousand tokens. Do not derive the context window size from a `compaction` entry, even when it comes last in the list.